**Three parallel reviewers in the Feature Development Plugin**

Three reviewing agents examine a newly built feature at the same time, each from a different angle. One looks at code quality and maintainability under the heading Simplicity/DRY/Elegance, where DRY means avoiding repetition. A second hunts for logic errors and checks functional correctness under Bugs/Correctness. The third compares the work with project standards and patterns under Conventions/Abstractions. Their shared goal is code that is simple, DRY, elegant and functionally correct. All three are `code-reviewer` agents, launched by Phase 6 (Quality Review) of `/feature-dev` in Anthropic's Feature Development Plugin.